A freelance developer named Tomás keeps background Claude Code sessions going for four different clients. On a morning reserved for a bakery's ordering site, he doesn't want to read past rows that belong to the other three codebases.

The `--cwd` flag of `claude agents` handles this. That command opens agent view, the Claude Code screen (in research preview) that lists background sessions and their state. Adding `--cwd` scopes the list to one project:

```bash
claude agents --cwd ~/clients/bakery-site
```

Claude Code v2.1.141 added `--cwd` to `claude agents`, shortly after agent view first appeared in v2.1.139. Tomás needs v2.1.141 or later to narrow the list this way.